**Decision guide: which Claude API context edit fits the bloat?**

Context editing on the Claude API (enabled with the beta flag `context-management-2025-06-27`) lets an application prune stale content from a long-running agent conversation. Two edits do the clearing, and the choice depends on what is filling the context window.

**Old tool output is the problem.** Use `clear_tool_uses`. A typical case is a 5,000-row ledger that the agent read while weighing its first claim and no longer needs for the second or third. The edit takes out older tool results and puts a short placeholder where each one was. Because of the placeholder, the model can still see that the call took place, even though the payload is gone. `clear_thinking` is the wrong choice here, since it does not target tool results.

**The tool call's arguments should go as well.** Stay with `clear_tool_uses` and set its `clear_tool_inputs` option. The edit then drops the input parameters of the call along with the result.

**Earlier reasoning is the problem.** Use `clear_thinking`. Thinking blocks are the reasoning Claude produces on the way to an answer or a tool call, and this edit removes the ones from prior turns.

| Stale content | Edit |
|---|---|
| Large tool result that is no longer needed | `clear_tool_uses` |
| Tool result plus the call's input parameters | `clear_tool_uses` with `clear_tool_inputs` set |
| Thinking blocks from prior turns | `clear_thinking` |

Whichever edit applies, each clear invalidates the prompt cache from the edited point onward.